Plan mode is a Claude Code mode in which Claude proposes exactly what it intends to change, including which files it will touch, before editing anything. Nothing is modified until the user approves. To enter it, press Shift+Tab, which cycles through the modes, until "plan" appears. Anthropic's Claude Code champion kit recommends introducing plan mode whenever a colleague asks, "How do I trust it with my code?"